**Counting main-agent input tokens and steps in TypeScript**

*Need a snippet: input tokens for the top-level agent only, no subagents, plus a step count. Claude Agent SDK, TypeScript.*

Keep a set of message IDs. The check `!message.parent_tool_use_id` skips subagent messages, and the set stops parallel tool calls, which share one ID and identical usage, from being counted twice.

```typescript
import { query } from "@anthropic-ai/claude-agent-sdk";

const seenIds = new Set<string>();
let totalInputTokens = 0;

try {
  for await (const message of query({ prompt: "Summarize this project" })) {
    if (message.type === "assistant" && !message.parent_tool_use_id) {
      const msgId = message.message.id;
      if (!seenIds.has(msgId)) {
        seenIds.add(msgId);
        totalInputTokens += message.message.usage.input_tokens;
      }
    }
  }
} catch (error) {
  console.error(`Session ended with an error: ${error}`);
}

console.log(`Steps: ${seenIds.size}`);
```

Each unique ID is one step (a request/response cycle), so `seenIds.size` is your step count. Don't reuse this loop for output tokens, since the per-step `output_tokens` is a placeholder.